Two questions keep coming up for a product lead at a biotech firm: which earlier studies resemble ours, and which route to the FDA looks likely? The research summary template of the clinical-trial-protocol skill in Anthropic's anthropics/healthcare GitHub repository calls for both answers. Under Similar Clinical Trials it lists the top 5-10 similar trials, each with NCT ID (the trial's identifier), title, phase, status and key findings. The pathway part has three fields:

```markdown
## FDA Regulatory Pathway
- **Recommended Pathway:** [510(k), PMA, De Novo, IND, NDA, BLA, etc.]
- **Regulatory Basis:** [Rationale for pathway selection]
- **Key Requirements:** [Major regulatory considerations]
```

The skill's README states that its protocols are not medical, legal or regulatory advice and do not substitute for FDA Pre-Submission meetings or legal review.